Goals, life details and account mentions that a prospect shared in an earlier conversation should not have to be asked for twice. If a connected meeting-intelligence tool such as Zocks already captured them, Claude is to reuse them, attribute them to that conversation, and not count them as missing information. Checking such a tool for a prior conversation is part of the prospect-intake skill in Claude for Financial Advisors, Anthropic's plugin for Claude Cowork.